Showing readers what a company is, how it developed, who runs it, what it sells and who buys from it takes five charts, all built from the company research written in Task 1. The research's Company Overview becomes chart_05, its Company History becomes the key milestones in chart_06, its Management Team write-up becomes the org structure in chart_07, Products & Services becomes the portfolio in chart_08, and Customers & Go-to-Market becomes the segmentation in chart_09. Task 4 of the initiating-coverage skill in the `anthropics/financial-services` repository defines these pairings.